Labeling the parts of a streamed Claude API reply, such as "[Thinking...]" above the reasoning and "[Response:]" above the answer, requires knowing when each part begins and what it holds. The Python SDK's stream signals the moment with an event of type `content_block_start`. The kind is in `event.content_block.type`, for example `"thinking"` or `"text"`.

```python
# stream comes from client.messages.stream(...)
for event in stream:
    if event.type == "content_block_start":
        kind = event.content_block.type
        if kind == "text":
            print("\n[Response:]")
        elif kind == "thinking":
            print("\n[Thinking...]")
```